`main.py`, the launcher menu of the Cardputer Buddy bundle in Anthropic's cwc-makers plugin, scans `/flash/apps/` when the Cardputer-Adv boots and lists every `.py` file there as a menu entry. Because of that scan, a file that is dropped into `buddy/device/apps/` in the local `build-with-claude` clone and then pushed to the device appears in the menu on the next boot.